**Checking an MCP server's versions up front**

A Model Context Protocol (MCP) client that prefers to know a server's supported protocol versions before issuing other requests does not have to rely on inline negotiation, where it guesses a version and retries after an `UnsupportedProtocolVersionError`. SEP-2575 ("Make MCP Stateless", created 2025-06-18) lets it ask first through the `server/discover` method, whose result carries the list:

```ts
supportedVersions: string[];
```

The call is optional for clients, which MAY use it or skip it. As the SEP is Final and reflects only the design at acceptance, the current specification should be consulted for present rules.